**Q: I'm fairly new to C#. What does the WinForms Zoom Video SDK sample get right that I should keep when I adapt it?**

The review in the Zoom plugin's "UI Integration Guide for Zoom Video SDK Windows" (Anthropic's knowledge-work-plugins repository) credits ZoomVideoSDK.WinForms with six practices. It marshals work to the UI thread with `InvokeRequired` plus `BeginInvoke` throughout. A 30fps frame-rate limit prevents UI overload. Before assigning a new bitmap, it calls `.Image?.Dispose()` on the old one. `OnFormClosing` runs `LeaveSession` and `Cleanup`. Its JWT token decoder handles URL-safe Base64 properly. Finally, every operation is wrapped in try/catch.